**Sandboxed commands fail with an `https://` loopback proxy**

Task commands such as `curl`, `pip` or `npm` in the sandboxed shell of Claude Desktop on 3P fail to connect when the pinned proxy is a loopback address written with `https://`. TLS verification against such a proxy does not succeed from within the sandbox, and a warning is logged as the sandbox starts. For a forwarding proxy on the same device, use the form `http://127.0.0.1:<port>` as the value of the managed key `egressProxyUrl`, which Claude Desktop supports from version 1.44121.1.